**Where the date goes when enabling tool search**

The suffix `20251119` appears once in a tool search declaration, and it belongs in `type`. Dropping it gives the value for `name`. In a Python SDK request to the Claude API, natural language search is therefore enabled with this item in the `tools` list:

```python
{"type": "tool_search_tool_bm25_20251119", "name": "tool_search_tool_bm25"}
```

Pattern-based search follows the same rule, pairing `tool_search_tool_regex_20251119` with `tool_search_tool_regex`. Both variants work on Claude 4.5 and later models. Other tools in the list may be deferred so that they load only when found, but never add `"defer_loading": True` to the search tool's own item.